Aisha, an estate agent, comes back from viewings to a crowded Zoom Phone mailbox. She would like the small app on her laptop to mark the voice messages she has handled as read and to remove the junk ones. Her developer needs to know which permission allows those two changes.

Both changes belong to the voicemail write scopes. In the Zoom plugin from Anthropic's `knowledge-work-plugins` repository, the file `classic-scopes.md` lists Zoom's classic OAuth scopes, meaning named app permissions, with their APIs. It describes `phone_voicemail:write` as viewing and managing your call voicemail information, and `phone_voicemail:write:admin` as doing so for all users. Each scope is associated with exactly two APIs: Delete a voicemail and Update Voicemail Read Status.

Aisha's own mailbox calls for `phone_voicemail:write`. A version serving every agent in her office would use `phone_voicemail:write:admin` instead.